**Q: Okay, walk me through it like I'm planning my Saturday. If I ask Claude where to go hiking, what happens?**

Anthropic used almost exactly this case in its April 23, 2026 announcement to show connectors appearing dynamically in the Claude apps. A connector is an outside app linked to Claude, and here the app is AllTrails. You ask Claude to recommend a weekend hike, and AllTrails surfaces nearby trails that match your preferences. If the first results don't fit, you refine them by asking for something shorter, more scenic or dog-friendly. The request, the results and the refinements all stay in the same thread.